**`connector_text` and three other block types in a handover turn**

`connector_text` is one of four kinds of content that the C#, Go, and Java Claude SDKs remove from history through their client-side refusal fallback middleware (beta). The others are thinking blocks, every `tool_use`, and each `server_tool_use` that has no result. Two conditions apply: the turn must contain a `fallback` block, which marks a switch to another model after a refusal, and the content must come before the last such block. The Python, TypeScript, Ruby, and PHP SDKs remove less than this.